**Scoring coherence and completeness without a human reading everything**

*We already compute overlap scores, but I care about whether each legal summary is accurate, complete and hangs together. What else can we automate?*

LLM-based grading fits that need. In this method, a large language model (LLM) such as Claude evaluates the quality of the generated summaries against a scoring rubric, which is the set of criteria the grader applies. The rubric isn't fixed: you can tailor it to your specific needs, assessing key factors such as accuracy, completeness and coherence. For sublease agreements, for example, a completeness item could ask whether the parties involved are all named. LLM-based grading is one candidate metric for a Claude legal summarization evaluation, alongside ROUGE, BLEU, contextual embedding similarity and human evaluation.